Because its infrastructure already lived there, a recruiting-software company reaches Claude through a cloud platform. An engineer now wants Anthropic to distinguish each client's traffic, and wonders whether going through the cloud rules that out. A product manager adds that she would like to advertise zero data retention (ZDR) to clients.

User profiles fit the engineer's goal. They let Anthropic tell apart the traffic of each end customer, a customer who uses Claude through your product, and they can be used when you access Claude through a cloud platform. That route has its own setup guidance from Anthropic, and it is where the engineer should start.

The manager's idea needs a conversation before any announcement. An organization on a cloud platform that plans to offer ZDR to end customers first asks its account team whether it can.